Clusters in several Google Cloud projects host an airline's crew-scheduling tools, but only nodes in `my-project` are supposed to run the helper that calls the Claude API. An operator wonders whether Anthropic can enforce that boundary.

It can, for Google Kubernetes Engine (GKE) workloads that use Workload Identity Federation (WIF) with `format=full` Google identity tokens. WIF exchanges a Google-signed token for a short-lived Claude API access token when the token satisfies a federation rule. Adding a `condition` to that rule restricts it to one project's nodes:

```text
claims.google.compute_engine.project_id == "my-project"
```

The pods must request their tokens from the metadata server with `format=full`. Registering another issuer would not separate the projects, because the single issuer `https://accounts.google.com` covers every Google Cloud surface and rules are what differentiate workloads. The condition belongs alongside an exact `claims.sub`, a pinned `claims.email` and a pinned `audience`.